A developer at a grocery chain uses strict schema validation in the service that approves employees' Claude requests. Every sample payload shows `"metadata": {}`, so she has written a rule that the field must be present and empty.

That rule is too tight for Inference hooks, the Claude Enterprise feature in which Anthropic sends a prompt frame, a JSON request body, to your AI security server before inference starts. `metadata` is a reserved extension map of string keys to string values. It is sent empty today, and the server should require nothing from it.

Her validator should tolerate the field's absence, its presence, and any keys that appear in it. In Python, with the parsed body in `frame`, this line reads it without failing when the field is missing:

```python
metadata = frame.get("metadata", {})
```

Her allow or deny logic shouldn't depend on any particular key being there.